**A directory sync list that stops at 1,000 records**

A Claude for Government directory sync (SCIM) client that omits `count` and expects the entire list in one response receives no more than 1,000 records. It also finds no `groups` in the user responses, although group membership and group mappings carry on unchanged. Both behaviors date from release 2026.11.12.1, where the cap was flagged as breaking and applied to the `/Users` and `/Groups` lists.